Most messages to a hostel-booking app arrive in English, but a growing share come in Portuguese, German and Korean. The developer routes all of them with Claude and reports one overall accuracy figure. The Korean-speaking agents say that figure doesn't match what they see.

A single blended number can hide a weak language. The success criterion to add is multilingual handling, which assesses Claude's ability to route tickets accurately in multiple languages.

The developer measures routing accuracy, meaning the share of tickets sent to the right team on the first try, separately for each language. English is the primary language here, so the other three are compared against it. The benchmark is a drop of no more than 5–10 percent in accuracy for non-primary languages. Korean tickets that fall further behind than that miss the target.